An agency account director has spent a quarter on press outreach, guest articles, a partner promotion, forum activity and review requests for a hotel client. The client now asks what numbers show whether any of it worked.

These are all earned channels, and the campaign-plan skill in Anthropic's marketing plugin (`/campaign-plan`) gives typical metrics for each:

- **PR/media**: coverage, share of voice and referral traffic.
- **Guest content**: referral traffic and backlinks.
- **Influencer/partner**: reach, engagement and referral conversions.
- **Community**: mentions, engagement and referral traffic.
- **Reviews/ratings**: review volume, rating and conversion lift.

The skill describes share of voice as a brand's mentions versus its competitors'. Referral traffic appears for three of the five channels, namely PR/media, guest content and community. The director can organize her report by channel and put the matching measures under each activity.